An idle that your own request caused says nothing about whether the agent finished. This matters in Claude Managed Agents (beta) when you stop an agent's turn partway through a job that uses workflow runs, which are executions of multi-agent programs the agent wrote. Once you have sent `user.interrupt`, a `session.status_idle` qualifies as evidence of completed work only if it comes later than your next input of one of two types, `user.message` or `user.define_outcome`. It still needs stop reason `end_turn`, with every run ended before it.